**Summary sent, originals left in place**

Long conversations are often shortened by compaction, where a compaction block summarizes earlier messages. Sending that block to the Claude API without removing the messages it covers can break preserved thinking on a model such as `claude-sonnet-5-5`. The request is rejected with a 400 error that may give no hint about what differs, so you must line up the failing request against earlier ones to find the change. You can recognize this error by its text, "The block is bound to a different conversation".